Someone working in Excel, PowerPoint, Word, or Outlook with the Claude add-in can use the same skills they turned on in their Claude settings. Describing the task naturally is enough: Claude applies a relevant skill automatically, with no separate invocation. When you would rather pick a particular skill yourself, such as `/deck-check` or `/debug`, bring up the list of available skills in the add-in's sidebar by typing `/`.